The Dazzer plugin, listed in the Claude plugin marketplace, includes seven skills: capturing-what-settles, checking-before-answering, handing-over-documents, keeping-your-place, saving-and-correcting, talking-with-the-person and using-dazzer. These skills are Dazzer's rules for using its memory, which a person and their team's AI tools read from and save to. They come with a connection named Dazzer that connects to graph.dazzer.io.